A training lead at a logistics firm had rolled Claude out to her staff and could report how many people logged in each week. Her director asked a harder question: were they getting better at working with it? She needed a reference point for skill, not just adoption.

Anthropic's AI Fluency Index speaks to that gap. It is an Anthropic Education Report, originally published February 23, 2026, that measures 11 observable behaviors across thousands of Claude.ai conversations to understand how people develop AI collaboration skills. Anthropic presents it as a baseline: a measurement of how people collaborated with AI at that time, and a foundation for tracking how those behaviors evolve as models change. She can cite it as a starting picture of skilled use, while noting that it describes Anthropic's anonymized sample rather than her own staff.